A remote MCP server must accept browser requests before Claude for Excel, PowerPoint, Word or Outlook can use it in a third-party platform deployment (Amazon Bedrock, Vertex AI, Microsoft Foundry or an LLM gateway). The reason is the request path: traffic goes straight from the user's machine to the server, and no Anthropic service sits in the middle. These servers are called connectors, and IT teams register them either in the Enterprise Admin Console or under the `mcp_servers` configuration key.